To make a skill, or a plugin that packages several skills, apply across all of Slack in Claude Tag, an admin adds it from one tab in the admin settings: click **Add**, choose the item, and confirm with **Add**. The reach can be narrowed later by opening the item's page from that tab and using **Assign access**. The tab is **Skills and plugins**, located under **Claude's access**.